**Two dashboard fixes compared: Claude Tag at Anthropic**

Anthropic's data team described two Slack cases in its August 13, 2026 article on Claude Tag, the product behind its data analytics agent. One began with a direct question to Claude, and the other illustrated Claude stepping in on its own.

| | Slow revenue dashboard | Missing usage category |
|---|---|---|
| Start | A data team member asked Claude why the dashboard took a few minutes longer than usual to load | A team member asked in a public channel whether a dashboard included a new usage category |
| Finding | Query results weren't being cached, and a bug slowed how results reached the page | The new segment was missing |
| Scope | Dozens of dashboards had the same caching error | One dashboard |
| Claude's work | Notified the owner and wrote the caching fix | Explained how the data was defined, proposed a fix, and drafted a PR |
| Review | The data team member reviewed the fix | A data scientist reviewed and approved, then Claude merged the PR and refreshed the dashboard |
| Timing | All impacted dashboards at full capacity in less than an hour | Answer and draft PR within 90 seconds |

The second case is the team's example of an optional behavior: Claude can be allowed to be more proactive in any chosen channel, reading along and helping when needed. The team reported that in one data channel over the preceding month, Claude Tag answered more than 75% of posted questions, typically within a minute or two, even without being called.

From threads like the first, the team draws its advice to keep the agent in shared channels and the work in threads instead of DMs. Readers absorb what broke and why without a written summary, anyone with useful knowledge can join in, and the thread remains as a reviewable historical record.